Running the Amazon Bedrock Mantle endpoint and the Invoke API side by side in one Claude Code session means using two providers. On a machine where an administrator restricts providers, sessions on unlisted ones are refused, so naming only one of the pair isn't enough for this setup. Both `"bedrock"` and `"mantle"` belong in the managed `allowedProviders` array, as in `{"allowedProviders": ["bedrock", "mantle"]}`. That setting requires Claude Code v2.1.285 or later.